**We're planning our first really big Zoom webinar through the Meeting SDK. A colleague says attendee video is already off by default, so there's nothing to change there. Is that true, and what else is recommended?**

Your colleague is right. The Zoom plugin's Meeting SDK webinars reference lists disabling attendee video first among its four best practices for large webinars, and notes that this is already the default for webinars. The other three call for action on your side:

- Use Q&A instead of chat, because it is more organized for large audiences.
- Pre-register attendees, which gives better tracking and control.
- Test with a practice session, which hosts can run before a webinar starts, to verify the setup before going live.